# Anatomy of a Full-Featured Plugin: `engineering-workflow`

Anthropic's knowledge-work-plugins repository contains a plugin named cowork-plugin-management, and its create-cowork-plugin skill ships a reference file, `example-plugins.md`, with three template plugins at different complexity levels. The most complete of the three is `engineering-workflow`. Besides its skills, it has four further components: an agent at `agents/ticket-analyzer.md`, hooks at `hooks/hooks.json`, a `CONNECTORS.md` file and an `.mcp.json` file.

The agent is a single Markdown file inside the `agents/` folder. Frontmatter, the block of fields between `---` lines at the top of the file, holds `name`, `description`, `model`, `color` and `tools`. Everything after the frontmatter is the agent's instructions.

Hooks are written in JSON. The template defines one `SessionStart` hook whose `matcher` is an empty string and whose `hooks` array has a single command entry:

```json
{
  "SessionStart": [
    {
      "matcher": "",
      "hooks": [
        {
          "type": "command",
          "command": "echo '## Team Context\n\nSprint cycle: 2 weeks. Standup: daily at 9:30 AM. Use ~~project tracker for ticket management.'",
          "timeout": 5
        }
      ]
    }
  ]
}
```

The echoed text is sample team context under a "Team Context" heading. It refers to `~~project tracker` rather than to a named product, and `CONNECTORS.md` explains that convention: plugin files use `~~category` as a placeholder for whatever tool the user connects in that category, which keeps plugins tool-agnostic. The same file documents the plugin's connectors in a table with four columns: Category, Placeholder, Included servers and Other options.